**Claude can't find the code behind a figure I moved over from the Claude Science desktop app. Can I get the script back?**

Often, yes. Work added to Claude from the closed Claude Science desktop app on or before December 16, 2026 may contain figures with missing scripts. You can still add those scripts, provided you haven't shared, upgraded, or archived the project since then.

1. Quit the Claude Science app.
2. Reload claude.ai/move-claude-science.
3. Add your work a second time.
4. Open a new chat in the project.
5. Ask Claude to use the figure's saved script, which is in "How this was made - more.txt".

If the project has been shared, upgraded, or archived in the meantime, this repair isn't available for it.